Seeing `localhost` or a private address as a tool server's location is legitimate in Inference hooks, the Claude Enterprise feature that sends tool call frames to an AI security server. Seeing no location means it is unknown and must not be read as safe. The location, built from the URL's scheme, host, and any non-default port, is supplied for some third-party tools as `tool_info.origin`. A companion flag always comes with it: true only if Anthropic makes the connection itself, false if the address is merely unconfirmed. That flag is `verified_origin`.